**Six questions that skill-creator's analyzer output answers**

Six kinds of information are recorded when the post-hoc analyzer in the skill-creator plugin (anthropics/claude-plugins-official) reviews a winning and a losing skill. Who won and why goes in `comparison_summary`. What the winner did well goes in `winner_strengths`, and where the loser fell short goes in `loser_weaknesses`. Scores and issues for following instructions go in `instruction_following`. Proposed changes go in `improvement_suggestions`, and each run's sequence of steps goes in `transcript_insights`. These six names are the top-level keys of the file `analysis.json`.